Imagine that a certificate authority (CA) was lost, or that its replacement failed or never finished, and a proxy on any host, added hosts included, might still present the old server certificate. Or imagine that an install with a history of connecting to the Claude Enterprise MCP tunnel gives blank fingerprint output, or a value missing from **Certificates** when an Owner looks. Both situations lead to the same action in the tunnel check: add the old CA's fingerprint from your records to the list.